Some companies find Enterprise Frontier Safeguards (EFS, beta) currently unavailable on Claude Models on Google Cloud (Google managed) and Amazon Bedrock. Some of those must also use EFS in a new organization and avoid stating, to their account team or in Anthropic's Verification Portal, that the existing organization is free of protected health information (PHI). The second rule applies when Legacy Zero Data Retention (ZDR) is also in place. What both groups share is a Business Associate Agreement (BAA) with Anthropic.